A health policy reporter is preparing an article on doctors who make their own software. She has two questions: what these doctors are building, and how they check that the results are safe. Anthropic's on-demand webinar "Claude Code for Healthcare: How Physicians Build with AI" addresses both. For the first, it offers live demos of physician-built solutions, showing what practitioners have built with Claude Code and the clinical and administrative problems that they are solving. For the second, it includes a discussion of safety and verification in clinical contexts, covering how physicians are approaching three matters when building with Claude Code: auditability, compliance and output traceability. The reporter can watch the demos for examples and draw on the safety discussion for the physicians' approaches to verification.